Suppose Claude asks, in a single turn, to click the search box of a bike shop's repair tracker, type a ticket number and press Enter. The click fails because the window has closed. Should the application still type?

It should not. With the `computer_toolset_20260801` computer use toolset, Claude often sends several `tool_use` blocks in one turn, which is called a batch action. The agent loop has to iterate over all of them instead of reading only the first, run them sequentially and stop at the first failure. Each remaining block is then answered with this text:

```
Not executed: an earlier computer action in this turn failed.
```

In the bike shop's case, the typing and Enter blocks both receive it. A loop that can't run batches yet has another option: the tool parameters can limit Claude to one action per turn.